Platform availability for Claude Managed Agents, Anthropic's offering for autonomous agents, is as follows:

| Platform | Status |
| --- | --- |
| Claude API | beta |
| Amazon Bedrock | beta |
| Claude Platform on AWS | beta |
| Claude Models on Google Cloud (Anthropic managed) | beta |

The status column reads the same in every row, so the feature carries beta status on whichever of the four platforms you pick.